When a company's investor relations site is unclear, Claude can fall back on web search or on SEC EDGAR, where the filing date of the most recent 10-Q (quarterly) or 10-K (annual) can be checked. The investor relations route itself means visiting `investor.[company].com` or `[company].com/investors` and sorting "Press Releases," "News" or "Earnings" by date. Both routes to the latest earnings release are described in the workflow of the earnings-analysis skill in Anthropic's anthropics/financial-services repository.